**Q: Out of the box, can users in a Claude organization share skills with each other, or does an admin have to enable it?**

It depends on the plan and the kind of sharing. The **Skill sharing** toggle, which covers sharing with specific colleagues, is on by default for Team plans and for Enterprise plans that haven't set a skills preference. The **Share with groups** toggle, for sharing with an entire group, is off by default, and an admin can enable it.

Organizations with HIPAA readiness or other regulated configurations start differently: both skills and skill sharing are off by default. An admin can enable them on the "Policy" tab of Organization settings > Plugins & skills.